The paused state of a scheduled deployment (an agent on a recurring cron schedule) in Claude Managed Agents (beta) has a narrow effect: it suppresses scheduled triggers from that point forward. Pausing does not interrupt sessions that the deployment already started, and those keep running. Manual runs are also still permitted, as this Python sequence shows.

```python
client.beta.deployments.pause(deployment.id)  # no more cron-fired sessions
client.beta.deployments.run(deployment.id)    # still creates a session now
```